Someone who wants to produce an animation, a brand asset or a piece of motion graphics can begin by telling Claude in words what it should be, and afterward adjust the outcome by hand in a visual editor. The plugin in the Claude marketplace built around this describe-then-refine workflow is called Stewdio, and the visual editor used for the refining step is Stewdio's own.